**Q: Can I block web search in Cowork on our managed computers without flipping the organization-wide switch?**

Yes. Add `disabledBuiltinTools` to the Claude Desktop policy that your device management tool installs. The key takes a list of tool names, written as a string.

On macOS, in the profile for the `com.anthropic.claudefordesktop` preference domain:

```xml
<key>disabledBuiltinTools</key>
<string>["WebSearch"]</string>
```

On Windows, under `HKLM\SOFTWARE\Policies\Claude`:

```reg
"disabledBuiltinTools"="[\"WebSearch\"]"
```

Once the member restarts Claude Desktop, Claude can't search the web in Cowork tasks or in Code tab sessions on that computer. Check the formatting carefully before deploying: if Claude Desktop can't read the value as a list, it turns off every built-in tool.